For a kiosk-content checker, Claude only has to open pages, look at them and click. The developer plans three methods and asks whether anything else is needed.

One more is. In the browser toolset (beta, Anthropic Python and TypeScript SDKs), a driver is a subclass of `BetaAbstractBrowserToolset20260801`, and every driver needs a state report: `_browser_state` in Python, `browserState` in TypeScript. It returns every open tab and what changed since the last report. The SDK calls it after each call that returns a result, including refused and failed ones, and any exception it raises becomes a `ToolsetUsageError` that stops the run.

Anthropic's example driver, `MyBrowser`, has this shape: `navigate`, `screenshot` and `left_click`, plus the state report. It runs with the SDK's tool runner and early start, which can begin a call while the response streams (`stream=True` and `run_tools_eagerly=True` in Python). A started call can't be taken back.